Developers who inspect MCP from a terminal instead of a browser are covered by one of the end-of-Q2 milestones in the Model Context Protocol community's Inspector V2 Working Group charter. The milestone calls for a command-line interface and a terminal UI to land on `v2/main` and run end-to-end against Inspector Core, the shared code that provides MCP and protocol interfaces. Those two tools are the CLI Inspector and the TUI Inspector, a work item owned by Bob Dickinson.